**Which Claude Code features am I paying context for on every single request? And does an output style count?**

CLAUDE.md and output styles both carry their cost on every request. For CLAUDE.md, the persistent instruction file, what counts is the content of each file that loads at session start.

An output style is a set of instructions that defines Claude's role, tone, and response format. It loads at session start and loads again when you switch styles, and what goes into context is the active style's full instructions. The Default style is the exception, since it loads nothing. Skill descriptions are also present on every request, but at a low cost, because a skill's full content loads only when used.